Imagine extracting a product's color, size, and material with the Claude API and modeling them as one string-to-string dictionary. That design gives Claude nothing to populate, since no key names appear in the resulting schema. Declaring `color`, `size`, and `material` as three separate fields fixes it. The rule for structured outputs schemas, sent in `output_config.format`, is to list every key of every object, and to avoid relying on a map, dictionary, or record type for fields that Claude should fill.